**My follow-up list is every Security posture control that the Compliance API rates `not_attested`, and I drop everything rated `descriptive`. Any holes in that?**

Two. First, `not_attested` includes entries whose `status` is `attestation_not_enabled`. Nobody can attest to those controls, and the Security posture page labels them Descriptive and leaves them out of its count, so filter them from the list.

Second, dropping `descriptive` wholesale can conceal a control that could not be read. Such an entry has the `status` `not_evaluated`. In Python, over the response's `controls` array:

```python
to_attest = [c for c in controls
             if c["rating"] == "not_attested"
             and c["status"] != "attestation_not_enabled"]
unread = [c for c in controls if c["status"] == "not_evaluated"]
```